Programmatic tool calling, abbreviated PTC, lets Claude write code that calls tools programmatically, with that code running in the code execution environment. Its benefit is lower latency and lower token consumption. The Claude Cookbook (platform.claude.com/cookbook) covers the technique in a November 2025 recipe by Pedram Navid, titled "Programmatic tool calling (PTC)" and tagged Tools.